# One Server or Several: Comparing Two with_server.py Commands

In the webapp-testing skill from Anthropic's anthropics/skills GitHub repository, local web applications are tested by native Python Playwright scripts that Claude writes. The skill ships a helper for the server side, `scripts/with_server.py`, which manages server lifecycle and supports multiple servers.

**When the helper applies.** The skill's decision tree sends Claude to this helper for a dynamic web app whose server is not yet running. Claude runs `python scripts/with_server.py --help`, then pairs the helper with a simplified Playwright script. An app whose server is already running takes the other branch, the pattern called reconnaissance-then-action, in which the rendered page is inspected before any actions are executed.

**Single server.** One `--server` command and one `--port` are given:

```bash
python scripts/with_server.py --server "npm run dev" --port 5173 -- python your_automation.py
```

**Multiple servers.** The skill's example starts a backend and a frontend:

```bash
python scripts/with_server.py \
  --server "cd backend && python server.py" --port 3000 \
  --server "cd frontend && npm run dev" --port 5173 \
  -- python your_automation.py
```

**What the two share.** Both commands end the same way, with `--` followed by the command to run, which is `python your_automation.py` in each example. Both also include a server started with `npm run dev` on port 5173.

**Where they differ.** The multi-server form repeats the `--server` and `--port` pair once for each server. Its backend is started with `cd backend && python server.py` on port 3000, and its frontend with `cd frontend && npm run dev` on port 5173.